With two CRMs or two portfolio platforms connected, either could hold the same fact about a household, and Claude is told not to guess which one counts. It locates the household in a single system, then puts one question to the advisor naming the systems for every overlapping kind of data, and sends the read only to the system chosen as book of record. Non-overlapping reads proceed normally. In Anthropic's Claude for Financial Advisors plugin, the `pre-meeting` skill follows this sequence under the name Ask-Once, Then Route Convention.